An e-learning platform holds some storage itself, while several university customers have registered their own buckets. The developer building its inventory report filters by customer ID, which works for the universities but gives her no obvious way to ask for the platform's own storage. Her workaround idea is to subtract the customers' entries from a larger list.

The Claude Admin API has a direct way. With Enterprise Frontier Safeguards (EFS), registered buckets are called External Storage and are listed by `GET /v1/organizations/external_storage`. Its `user_profile_ids[]` filter takes up to 10 IDs, and an empty entry in that filter matches storage that the caller holds itself.

She therefore puts an empty entry in `user_profile_ids[]` for the platform's own storage. The same rule explains a possible surprise: a blank ID passed by mistake would match the platform's storage rather than a university's.